**Reply to a new teammate who proposed running everything at `max`**

Hi Priya,

You asked why our Claude Opus 4.8 services don't all use the top value of the effort parameter, the Claude API setting that trades intelligence against token spend, speed and cost.

The short answer is that `max` has to earn its place. On Claude Opus 4.8 it improves performance in some use cases. The additional tokens might bring diminishing returns, though, and the model can sometimes overthink at that level. Pick our most intelligence-demanding tasks, test `max` on them, and compare the results before adopting it.

For the refactoring agent, begin at `xhigh`. It is the recommended starting level for coding and agentic work on Claude Opus 4.8 and the best one in most such cases. Whether you end up at `xhigh` or `max`, give the request a large max output token budget so the model can think and work through its subagents and tool calls. Try 64k tokens first and adjust from there.

The report-writing service is not a coding agent, but its quality depends on intelligence. For most workloads like that, `high` is the floor. It balances token usage with intelligence.

You also wondered whether the prompts we wrote for Claude Opus 4.7 need a rewrite. They should carry over, since Claude Opus 4.8 performs well on them unchanged. Its particular strengths are long-horizon agentic work, knowledge work, vision and memory tasks. Spend your upgrade time on effort experiments, because that setting likely matters more for this model than it did for any earlier Opus.